**Does `/claude-api hillclimb` ever make more than one change in a round?**

In one situation, on purpose. `/claude-api hillclimb` improves a Claude-powered app against a fixed eval, normally one change per round so you know which change produced which effect. The breadth pass breaks that rule: when a dozen uncovered dimensions each cost <=2 failures, it adds minimal coverage for all of them together. Three things justify this. The dimensions are independent of each other. The goal of that round is coverage, so attributing the gain to one edit isn't the question. And no single dimension would move the score enough to measure by itself. One such round covers more ground than the serial loop would in ten.